Claude for Excel can be deployed by organization admins through the Microsoft 365 Admin Center in four steps:

1. Under Settings, Org Settings, User owned apps and services, turn on "Let users access the Office Store".
2. Go to Settings, Integrated apps, Add-ins.
3. Search for "Claude for Microsoft 365" in Microsoft AppSource.
4. Assign the add-in to the organization or to specific users or groups.

Deployment fails if the admin role was activated through Microsoft Entra Privileged Identity Management (PIM), because the Integrated apps page does not recognize such roles.